**Does customer billing through Claude Platform OAuth cover `/v1/chat/completions`, or only `/v1/messages`?**

It covers both. In this beta service, a request to either endpoint that carries the access token of a `billing:attribution` connection is billed to that connection's customer.

Who pays and who authenticates are separate matters. The token authenticates as your app's operator service account, not as the customer, while the charge for those requests goes to the customer's Claude organization.

Don't assume the token works across the whole Claude API. It is accepted only on a specific list of endpoints for calling Claude with a customer's access token, and any other endpoint refuses it.